The continue request, a `user.message` that asks the agent to carry on with its runs, may be required before dynamic workflow runs proceed in an interrupted Claude Managed Agents (beta) session. After a `user.interrupt`, the runs might wait for exactly this message. Plain wording is enough:

```text
Continue the workflow runs you started.
```

Check the session's state before sending it. A session that is `idle` with `budget_reached` needs its budget raised or removed first, since a `user.message` returns 400 in that state.